**Q: I've signed plenty of AWS requests with SigV4. What service name do I use for the Managed Agents Update Session call on Claude Platform on AWS?**

The service name is `aws-external-anthropic`. In curl it is the last part of the signing string, after the region:

```bash
--aws-sigv4 "aws:amz:$AWS_REGION:aws-external-anthropic"
```

An easy check is the endpoint itself, because the same name begins the hostname: `https://aws-external-anthropic.$AWS_REGION.api.aws/v1/sessions/$SESSION_ID`. In Anthropic's example call, the `$AWS_REGION` variable likewise appears in both the hostname and the signing string.

The credentials for signing go in `--user "$AWS_ACCESS_KEY_ID:$AWS_SECRET_ACCESS_KEY"`. Update Session is part of the Managed Agents beta, and the example sends `anthropic-beta: managed-agents-2026-04-01` with the signed request.